**Q: We have hooks in managed settings, and I'm also writing a Claude Code mod. Which one sees a tool call first?**

The managed hooks do. In Claude Code, hooks in managed settings run before any mod's `tool.call` hook, the handler a mod registers to see each tool Claude is about to use.

The order matters most when a call is blocked. If a managed hook blocks the call, no mod's `tool.call` hook runs for that call. A mod that logs tool calls from `tool.call` records nothing for it, and a mod that would have changed the arguments, asked the user a question, or answered the call itself never gets the chance.